Insights is a resource section of claude.com, located at claude.com/resources/insights. It is described as "Research, trends, and analysis on how AI is reshaping the way organizations work, plan, and build." Its listings are dated articles, and many carry a product tag such as Claude Platform, Claude Enterprise, Claude Code or Claude Cowork. Entries include "How people are using Claude Cowork" (Jul 7, 2026), "Migrating our Messages API to Rust" (Nov 25, 2026) and "The political economy of multi-agent governance" (Dec 9, 2026).